**Changing sign-in flows without a new sign-in**

An administrator of Claude Desktop on 3P with Microsoft Foundry can move users between two of the in-app Entra ID sign-in flows without the change itself forcing a fresh sign-in. The reason is that both save an identical refresh token for one app registration, encrypted through Keychain on macOS or DPAPI on Windows. The pair that shares storage this way is the device-code flow and the browser flow.